Athena Intelligence's customers collectively run more than 10,000 autonomous workflows every week, according to Anthropic's case study on the startup, whose autonomous agent for knowledge work is powered mostly by Claude. The case study gives a monthly figure too: over 100,000 assets are created or edited across customers. An asset here means an item such as an email or a pptx, xlsx or docx file.